# Decision Guide: Bare `WebFetch` or `WebFetch(domain:*)` in Claude Code

Two permission rules cover every URL that Claude might fetch. One is the bare rule, `WebFetch`, which has no `domain:` part. The other is the wildcard rule, `WebFetch(domain:*)`, which needs Claude Code v2.1.172 or later to match fetches. They aren't equivalent, mainly because only the `domain:` form in your settings also adds its domain to the sandbox's allowed or denied domain list.

| You want | Rule | List |
| :- | :- | :- |
| Fetches without prompts, with sandboxed commands reaching the same hosts as before | `WebFetch` | `allow` |
| Fetches without prompts, plus sandboxed access to any host your sandbox settings don't refuse | `WebFetch(domain:*)` | `allow` |
| The `WebFetch` tool removed, with sandbox reach unchanged | `WebFetch` | `deny` |
| The tool kept but each fetch refused, and sandboxed commands cut off from every host | `WebFetch(domain:*)` | `deny` |

**Do artifact reads matter to you?** Artifacts are the pages that the Artifact tool publishes on claude.ai. The Artifact tool's reads of them aren't affected by a bare `WebFetch` deny or ask rule. To deny those reads, or to be prompted before each one, choose a `domain:` rule that covers `claude.ai` or the `*.claudeusercontent.com` content host. Both `WebFetch(domain:claude.ai)` and `WebFetch(domain:*)` qualify. A blocked read produces a denial that names the rule responsible.

**Is the installation older?** Before v2.1.268, the bare form did reach artifacts: a bare `WebFetch` deny rule blocked every artifact read, and a bare ask rule prompted ahead of each one.